**Our Google Cloud project was already linked when we added Claude Models on Google Cloud (Anthropic managed). How does the new Claude Platform organization get connected to ours?**

Through a refresh. In Anthropic's Verification Portal, go to the **Linked accounts** page, open the project, and click **Refresh**. That verifies the account again and links its new Claude Platform organization to yours. The same action applies when Claude Platform on AWS is set up after an AWS account was linked.

You can't undo the resulting link yourself, so first check for reasons to wait, as you would before linking an account.

The button appears only for an AWS account or Google Cloud project that you linked with the "Link a cloud account" steps.